Jonas, an analyst whose company is on Claude's Enterprise plan, told Claude it could use a file-updating tool freely, but it still pauses for his confirmation. He suspects the setting didn't save. This behavior is possible with the Microsoft 365 connector on Team and Enterprise plans: Claude can still ask before it makes a change, even when a tool's permission is **Always allow** or the message box's **Permission mode** is **Auto**. On those same plans, an Owner or Primary Owner can also limit the approval choices people have, so Jonas may not be able to choose every option for **Permission mode**, **Tool permissions**, or scheduled tasks. When Claude asks, he reads the request and selects **Allow once** to approve that change.